Logging every allowed call as "executed" gives wrong results for custom tools in Claude Managed Agents. With a custom tool, passing the permission check means that your application may now run the call and return a `user.custom_tool_result` event. It is not a report that the work was done. Keep this reading for `agent.custom_tool_use` events: there, `evaluated_permission: "allow"` means "yours to run", not "already ran".